Priya's Model Context Protocol (MCP) server remembers each connection: once a client opens a project folder, the server starts showing that client extra files in its catalogue. Two clients with identical credentials end up seeing different lists.

That design breaks a rule of the MCP 2026-07-28 specification. The shared files are resources, and a server that declares the `resources` capability MUST answer `resources/list` with the set of resources currently available to the requesting client. The set MAY be empty, and it MAY change over time, but it MUST NOT differ per connection or shift as a side effect of other requests on the connection.

Priya should remove the connection-based memory from her listing logic, and still reply when she has nothing to offer. The set may differ according to the authorization presented on the request.